**A Claude tool with no required arguments**

Some tools need no mandatory input. A Claude tool schema, the JSON definition of a function that Claude can call, expresses this with an empty list, and an argument can still state a default value. These two lines from a Python schema show both settings:

```python
"default": "%Y-%m-%d %H:%M:%S"   # inside the date_format property
"required": []                   # inside input_schema
```

They come from the example `get_current_datetime` tool, where `date_format` is the optional argument that has the default.